A trial sized for its primary efficacy endpoint alone may lack the power to detect clinically meaningful differences in its secondary endpoints. Where that power is limited, those secondary analyses may be treated as exploratory and hypothesis-generating. A generated protocol is expected to say so, and to acknowledge that no formal powering exists for multiple comparisons across all the secondary endpoints. These statements go in Section 9.2 of the protocol written during Step 4 (operations and statistics) of the clinical-trial-protocol skill, published by Anthropic in the anthropics/life-sciences repository.